# Lab: printing grouped usage rows without tripping on `None`

This lab uses the Anthropic Python SDK and the beta Usage and Cost Analytics API. The SDK sends the beta and version headers and fetches later pages as you iterate.

```python
import anthropic

client = anthropic.Anthropic()

rows = client.beta.organization.analytics.usage.list(
    starting_at="2026-09-01T00:00:00Z",
    ending_at="2026-09-08T00:00:00Z",
    group_by=["actor", "model"],
)

for row in rows:
    who = row.group.actor or "unattributed"
    model = row.group.model or "no model"
    print(row.starting_at, row.ending_at, who, model, row.usage.total_tokens)
```

**Step 1: find the parts of a row.** The loop touches all of them. `starting_at` and `ending_at` bound the period, `group` contains the dimensions, and `usage` contains the metrics. The cost endpoint names its metrics object `cost`. Print `row.group.workspace_id` and you get `None`, because `group` includes every dimension and those not requested are `null`.

**Step 2: explain the `model` fallback.** Requesting a dimension does not promise a value. Code execution usage has no model, so its rows keep `model` as `null` even in this grouped query.

**Step 3: explain the `actor` fallback.** When usage cannot be tied to any identity, the row has `actor: null`.

**Step 4: inspect a populated actor.** It is an object, not a string, and its `type` field says what kind of identity it describes. The possibilities are a user, a service account, a federated cloud identity (an AWS or Google Cloud principal, seen in organizations that access Claude through their cloud platform), or an API key. A key appears as the actor only if no user, service account or federated identity is behind the request.